`speed` is the Messages API request field that opts a call into fast mode, Claude's premium-priced configuration for up to 2.5x higher output tokens per second. Give it the value `"fast"`, as in this Python SDK request to Claude Opus 5.5:

```python
client = anthropic.Anthropic()

response = client.messages.create(
    model="claude-opus-5-5",
    max_tokens=1024,
    speed="fast",
    messages=[{"role": "user", "content": "Summarize this changelog"}],
)
```

Microsoft Foundry is the exception. There the field is left out, and the request goes to a deployment of the fast mode model.